**Two web settings that fall back instead of merging**

Domain lists from several agents are enforced together in a multiagent session of Claude Managed Agents, a beta feature, but two other web tool settings follow a fallback chain. A thread that configures its own value uses that value. Without one, it takes the calling agent's value, and failing that, it uses what the session's agent currently has configured. The settings resolved this way are `max_content_tokens`, the cap on fetched page content for `web_fetch`, and `user_location`, which localizes results for `web_search`.